**Questions and answers on Code Modernization**

*What is Code Modernization, and where is it found?*
It is a plugin listed on claude.com in the Claude marketplace. Its purpose is guided modernization of legacy code.

*Which codebases does it cover?*
The listing describes it as being for any legacy codebase. COBOL, legacy Java/C++ and monolith web apps are the examples that it names.

*How does a user begin?*
A user starts the plugin with the `/modernize` command.

*Does the plugin follow a defined method?*
Yes. Code Modernization uses a structured workflow written as assess / map / extract-rules / reimagine / transform / harden. The sequence opens with assess and closes with harden, and the four stages between them are map, extract-rules, reimagine and transform.

*Are agents involved?*
They are. The plugin includes specialist agents, and its workflow is paired with specialist review agents.

*Is security part of the plugin?*
Security hardening is one of the features that Code Modernization includes.

*What does it offer for reporting and for following the work?*
Two features apply. The plugin includes a one-page report, and it has a live progress pane.

*Is the live progress pane required?*
No. The pane is optional. It is also marked as early access, a label that the listing attaches to the pane alone among the plugin's features.